**Which form fields can a co-browsing agent ever see unmasked?**

When a support agent views a customer's form remotely, some fields should stay hidden for good and others only until consent is given. An SSN, a password or a credit card number falls in the first group (Tier 1) and is never shown to the agent. A bank account number or tax ID falls in the second (Tier 2): hidden by default, revealable with consent. The partner-built Zoom plugin in Anthropic's knowledge-work-plugins repository calls this split progressive privacy masking, a feature of its Form Completion Assistant use case for the Zoom Cobrowse SDK.